Teams that avoid beta features still have a cache-safe way to repeat an instruction during a Claude API tool loop. When building the user message that returns tool output, they place the `tool_result` blocks first and the reminder after them as a `text` block. Previous turns keep their reminders unchanged, so the cached prefix continues to match. With Claude Sonnet 5.5 this should not be done after every result, as the model can ignore it. This layout is the fallback for the turn-scoped system messages of beta `mid-conversation-system-clear-at-2026-08-21`.